A web developer asks his Python agent in the prompt to leave `.env` files alone, but he wants his own code to enforce the rule.

A `PreToolUse` hook in the Claude Agent SDK is a callback that runs on a tool call request and can block or modify it. Its `hookSpecificOutput` holds `permissionDecision` (`"allow"`, `"deny"`, `"ask"` or `"defer"`), `permissionDecisionReason`, and `updatedInput` for modifying the tool's input. He registers this callback with a `"Write|Edit"` matcher:

```python
async def protect_env_files(input_data, tool_use_id, context):
    file_path = input_data["tool_input"].get("file_path", "")
    if file_path.split("/")[-1].lower() == ".env":
        return {
            "hookSpecificOutput": {
                "hookEventName": input_data["hook_event_name"],
                "permissionDecision": "deny",
                "permissionDecisionReason": "Cannot modify .env files",
            }
        }
    return {}
```

For any other file, the callback returns `{}`. That is not an approval: it makes no decision, so the normal permission flow applies.